Claude Fable 5.2 did not turn its higher cost into a higher score on the 44 DeepResearch Bench II tasks scored for every model, run at default effort on the Messages API. It cost 4.3 times as much as Claude Sonnet 5.5 for no measurable gain. It cost 2.9 times as much as Claude Opus 5.5 and scored 1.9 points lower. Against Claude Fable 5.1, it cost 20% to 61% less at each effort level and scored 4.7 to 7.0 points lower. Measure what a more expensive model buys on your own workload.